A reader looking for every part of a generated protocol in one place should open `waypoints/02_protocol_draft.md`, where the clinical-trial-protocol skill in Anthropic's anthropics/healthcare repository concatenates all protocol sections. Someone who wants only Sections 8-11 can open `waypoints/04_protocol_operations.md` instead, a new file created just before the concatenation. Both writes are performed by Step 4 of the skill, "Clinical Protocol Operations and Statistics".